Two **Refresh** messages in the Verification Portal say why a Claude Platform organization wasn't linked for a linked cloud account, and each has its own remedy.

| Message | Remedy |
| --- | --- |
| “No Claude Platform organization was found for this account” | If the organization was created recently, click **Refresh** again in a few minutes. |
| “The Claude Platform organization on this account is already managed under another Verification Portal profile” | Sign in as an admin of that organization, or contact Anthropic support. |